**Self-hosted Managed Agents sandbox can still reach any host. I assumed `networking: { type: "limited" }` would lock it down. What's wrong?**

Nothing is broken. The `networking` block has no effect on a Claude Managed Agents environment whose config is `{type: "self_hosted"}`. The `limited` and `unrestricted` policies govern containers in Anthropic's infrastructure. In self-hosted mode, `bash`, file operations and code execute in a container that you run, so egress (outbound network access) is yours to control, and any restriction has to be enforced on your side.

One related point: self-hosted environments don't limit the `web_search` and `web_fetch` tools either, which run on Anthropic's servers. Turn them off with `enabled: false` on the tool's `configs` entry in the agent toolset unless the job needs the web.